# Which entry to pick in the command menu of the Claude Code VS Code extension

Typing `/` in the prompt box of the Claude Code extension for VS Code opens the command menu, where you run commands and change how Claude Code is set up. An entry marked with a terminal icon opens in VS Code's integrated terminal. The version numbers below are extension versions.

**You want to find a command and run it.** Choose **Slash commands** (v2.1.257 or later). It lets you browse and filter commands such as `/usage` or `/remote-control`, and run the one you select.

**You want to work on Claude's written instructions.** Choose **Instructions** (v2.1.274 or later) to open the CLAUDE.md files that Claude reads, or to create them.

**You want to check what Claude has saved as memories.** Choose **Memory**. From v2.1.274 it switches auto memory on or off. Reading, editing and deleting saved memories needs v2.1.275, and those actions are available while auto memory is on.

**You want a different output style.** Choose **Output styles**. Picking an existing style works from v2.1.257, while building a custom one takes v2.1.261.

**You want to control a skill's visibility.** Run `/skills` (v2.1.280 or later).

**You need to know whether Claude's Bash commands are sandboxed.** Choose **Sandbox** (v2.1.280 or later). Besides showing the current state, it lets you switch the sandbox mode and add excluded commands.